**IP allowlist in the Admin API: operations and eligible organizations**

The IP allowlist of an organization became accessible through the Admin API on December 9, 2026, as a beta capability. Two operations were offered: reading the allowlist and replacing it. Two kinds of organization were covered, namely Claude Console organizations and Claude Enterprise (claude.ai) organizations. The beta had its own credential requirements, beta header, and limits to check before use.